A university research cluster's administrator, Tunde, likes a tidy disk. This morning he installed the newest release's Claude programs on the lab's Linux host, and he is tempted to delete last month's files straight away.

For Claude Desktop SSH remote sessions, the preinstalled remote server and Claude Code in `/usr/libexec/claude-desktop-ssh` should stay until two things are both true. First, every Claude Desktop device has updated, since a laptop still on the earlier release needs the older programs. Second, nothing runs from the old files any longer.

Tunde confirms the first condition by checking the researchers' devices. For the second, he runs this command as root on the host to list what still runs from the folder:

```bash
ls -l /proc/[0-9]*/exe 2>/dev/null | grep /usr/libexec/claude-desktop-ssh/
```

If one device lags behind, or an old file still appears in the list, he leaves the old versions in place.